Oleksandr joined a fintech company as a DevOps engineer and inherited several catalogs of Claude add-ons. Nobody left notes. He wants a Rust utility that shows which catalogs the organization has, opens one for inspection, and changes it when needed.

These catalogs are plugin marketplaces, and the Anthropic Rust SDK reaches them through `client.organization().plugin_marketplaces()`. He starts with `list(PluginMarketplaceListParams)`, which calls `GET /v1/organizations/plugin_marketplaces` and returns `Page<PluginMarketplace>`. For one marketplace, `retrieve(PluginMarketplaceRetrieveParams)` calls `GET /v1/organizations/plugin_marketplaces/{marketplace_id}`. To change it, `update(PluginMarketplaceUpdateParams)` sends `POST` on the same path. Both `retrieve` and `update` return `PluginMarketplace`.

The resource has no create or delete method. Oleksandr's utility can therefore work with existing marketplaces, but it cannot add a new one or remove an old one through `plugin_marketplaces()`.